**`tool_use` blocks from a script**

`tool_use` blocks carry a script's calls to your tools in programmatic tool calling on the Claude API, just as they carry the model's direct calls. Your code runs each call and answers with a `tool_result` block whose `tool_use_id` matches the block's `id`. Those results must be the whole user message, with nothing else added. In this Python example, `m` is the response and `list_paid_claims` is your tool's implementation.

```python
results = [
    {"type": "tool_result", "tool_use_id": b.id, "content": list_paid_claims(**b.input)}
    for b in m.content
    if b.type == "tool_use"
]
if results:
    history.append({"role": "user", "content": results})
```